A procurement analyst at a logistics firm has been handed an industry report on automation software and asked whether its findings can be trusted for a budget memo. Her first question is simple: who was actually asked, and how many of them were there?

For The 2026 State of AI Agents Report, Anthropic worked with the research firm Material to survey over 500 technical leaders in the United States. The respondents came from companies of different sizes and from different industries. The survey had two aims: to understand how organizations were using AI agents, meaning software that reasons and acts on its own, and to learn where those organizations saw opportunity in 2026.

In her memo, she can therefore describe the findings as the views of more than 500 US technical leaders, gathered by Anthropic in partnership with Material, rather than as a global sample.